Have your secrets manager ready before creating a key on claude.ai's API settings page, because the full value won't be displayed a second time. Copy what appears after creation and store it immediately. You can recognize the value by its opening characters, `sk-ant-api01-`, the prefix on the secret of an Enterprise Admin API key that a Claude Enterprise organization creates in claude.ai.